Speed of work is the benefit that Anthropic attributes to early adopters of frontier AI in the life sciences. By Anthropic's account, organizations in this field are giving frontier AI to two groups, scientists and regulatory teams, and the organizations that moved first are seeing real gains in the pace at which they can work. The claim appears in Anthropic's guide titled "The Enterprise AI Transformation Guide for Life Sciences."